Ruby and PHP applications that manage their own Model Context Protocol (MCP) client can convert MCP types for the Claude API with the Anthropic SDK's client-side MCP helpers, each backed by an official MCP library. In Ruby that library is the `mcp` gem:

```bash
bundle add anthropic mcp
```

PHP relies on the official MCP PHP SDK, packaged as `mcp/sdk` and installed together with the Anthropic SDK and Guzzle:

```bash
composer require "anthropic-ai/sdk" "guzzlehttp/guzzle:^7" "mcp/sdk"
```